**Q: Our agent's version history in Claude Managed Agents is filling up with throwaway experiments. Is there a cleaner way to test a change once, and which settings can I vary?**

Put the experiment on the session. When you create it, pass `agent={"type": "agent_with_overrides", "id": agent.id, ...}` and add the fields to replace. Five fields can be overridden: `model`, `system`, `tools`, `mcp_servers` and `skills`. In Python:

```python
session = client.beta.sessions.create(
    agent={
        "type": "agent_with_overrides",
        "id": agent.id,
        "system": "Answer in three sentences or fewer.",
    },
    environment_id=environment_id,
)
```

The change lasts for that single session: the agent isn't modified and no new version is created. The same form lets you try another model or grant an extra tool. Each value you supply replaces the agent's value in full, so a `tools` override has to list every tool the session should have.